**`managedMcpServers` lists made only of `policy-only` entries (Claude Desktop)**

`managedMcpServers` is unreadable to Claude Desktop releases earlier than v2.110.0 (2026-09-15) when every entry has `transport` set to `policy-only`, the value that release added for setting `toolPolicy` on a plugin-provided MCP (Model Context Protocol) server. Until those devices update, they leave two kinds of MCP server out of Code sessions: servers that users added themselves and servers that a project's `.mcp.json` declares. Administrators should not deploy a list consisting solely of `policy-only` entries before every device has updated.